Agents at an insurance call center read suggested replies while the customer waits. Hoping to keep suggestions quick, a developer forced the backup model to top speed. Now some declined prompts stay declined.

In server-side fallback on the Claude API, `speed: "fast"` on a fallback entry means fast mode only. The attempt never drops to standard speed, and it can fail in two ways:

- If the named model has no fast mode, the whole request returns a 400 error.
- If your fast mode limit on that model is 0 or has been reached, you get the previous refusal rather than an answer.

A slower suggestion still helps a call-center agent, so the developer should remove `speed` from the entry and keep `speed: "fast"` on the request. The attempt then runs fast where that is available and has room, and at standard speed otherwise.